A legal research assistant uses two models: one does the work, and a second gives it advice along the way. The developer upgrades the working model from Claude Fable 5.1 to Claude Fable 5.2 and asks whether the second model can stay as it is.

On Claude Platform this arrangement is the advisor tool. The working model is the executor, and the model it consults is the advisor. A Claude Fable 5.2 executor needs a Claude Fable 5.2 or Claude Mythos 5.2 advisor, so he must set the advisor's `model` to `claude-fable-5-2` or `claude-mythos-5-2`. Leaving Claude Fable 5.1 as the advisor doesn't meet the requirement.

Access decides which one he picks. Claude Fable 5.2 is open to all customers on the Claude API. Claude Mythos 5.2 has the same capabilities but is available only to organizations verified through Anthropic's verification programs.